**My script prompts Claude, checks the result and prompts again until a report is good enough. Does Claude Managed Agents offer that loop built in?**

Yes, the feature is called an outcome, and it is part of the Managed Agents beta. An outcome turns a session from a conversation into work toward a finished artifact. You write a rubric that states what "done" looks like for the report and send it in a `user.define_outcome` event. The harness then cycles through iterate, grade and revise on its own. Three things end that cycle: the artifact meets the rubric, the iteration count reaches `max_iterations`, or the run is interrupted. Passing the rubric is therefore not the only way out, since the cap or an interrupt can stop the loop first.